**Runbook: six steps to clear Claude API calls from a `limited` sandbox**

Applies to: Claude Managed Agents (beta, header `managed-agents-2026-04-01`), `limited` cloud sandboxes whose code calls the Claude API.

Deadline: finish before December 14, 2026. The API rejects some of these calls, but before that date it accepts many of them, so a call that works today may still need moving. Access tokens and other Claude credentials are in scope along with API keys, because they can fail too.

1. **Find keys and callers.** Search the files, repositories, agent prompts and deployments that sessions use. For files and repositories:

```bash
# API keys and Claude Code routine tokens
grep -rnE 'ANTHROPIC_API_KEY|sk-ant-|claude_code/routines' .
# Claude API access tokens
grep -rnE 'ANTHROPIC_AUTH_TOKEN|ANTHROPIC_PROFILE|fdrl_' .
# Self-hosted worker credentials
grep -rnE 'ANTHROPIC_ENVIRONMENT_KEY|ANTHROPIC_WORK_SECRET' .
```

   Look through vault credentials as well for API keys from any Claude organization, then trace each key to the sandbox code that uses it.
2. **Establish ownership.** Record which organization owns each key, and whether it is the session's organization (the one running the session). Send no test request with a routine token, because a valid one starts a run.
3. **Write the list.** It holds each call made with another organization's key and each call documented as failing with a key from any organization. Calls that still succeed go on it too.
4. **Move the calls** out of the sandbox.
5. **Remove keys.** Take every API key that another organization owns out of the places covered in step 1.
6. **Verify.** Run the step 1 search again.

Done when: no sandbox code makes a call from the list, and no other organization's API key remains anywhere that was searched.